# Questions and answers: post-quantum cryptography in Anthropic's defender guidance

These answers reflect the views of Anthropic Cybersecurity Lead Michael Moore in "Seven security projects for defenders to start now" (December 18, 2026), where the move to post-quantum cryptography (PQC) is the seventh project.

**Does the NSA's guidance matter to a team that doesn't run National Security Systems?**
Moore says it does. National Security Systems are the audience that the NSA wrote for, but he considers the guidance a good place for any security team to begin.

**What is crypto agility, and where is it covered?**
The term describes systems in which algorithms can be swapped without major rework. NIST's paper on crypto agility explains how to approach a transition to systems of that kind, which Moore describes as "a good idea."

**Can PQC be run as a standalone effort?**
Moore says the work depends on the other projects he describes. He names three things that shorten the migration: a good inventory, automated rotation of certificates and keys, and a fast, safe path to production.

**How is progress measured?**
The suggested PQC metric is the share of an organization's systems that a cryptographic inventory covers. It measures coverage. The incident response metric, by contrast, measures speed: the time from first alert to containment in the team's last real incident or live exercise.

**Where can a team report what it has learned or ask for help?**
Anthropic invited defenders to share what they tried, what worked and what didn't, and where support is still needed. They can reach out to their account team or write to cyber-defenders@anthropic.com.